An equipment rental owner wants a list of deals that have gone quiet. She notices that a few of them show no date for the most recent touch and wonders whether those should be skipped as incomplete.

They should not. The Salesforce Opportunity field involved is `LastActivityDate`, which is set by completed Tasks and Events. On a record where no activity has ever been logged, it is null. The `crm-autopilot` skill in Anthropic's small-business plugin uses this field for stale-deal detection and reads a null as the quietest deal, not as "no data". A deal of hers with an empty date therefore ranks as quieter than any deal that has an old date.